**Message to a teammate: reusing our federation rule for your repository**

Hi Priya, here is the Python template we use with the Admin API for workload identity federation, the mechanism that lets a GitHub Actions job exchange its token and act as a service account. `issuer` and `sa` are the issuer and service account objects we created earlier. Run it with an `org:admin` OAuth token, because API keys are rejected for these calls.

```python
client.beta.organization.federation.rules.create(
    name="gha-deploy",
    issuer_id=issuer.id,
    match={"audience": "https://api.anthropic.com",
           "claims": {"repository_id": "<repo-id>", "repository_owner_id": "<owner-id>",
                      "ref": "refs/heads/main", "event_name": "push"}},
    target={"type": "service_account", "service_account_id": sa.id},
    workspace_id="wrkspc_...",
    oauth_scope="workspace:developer",
    token_lifetime_seconds=600,
)
```

**Yours to fill in.** Run `gh api repos/OWNER/REPO --jq '.id, .owner.id'`. The first value replaces `<repo-id>` and the second replaces `<owner-id>`. Leave the quotation marks in place: match values are strings. Then set `name` and `workspace_id`. The scope `"workspace:developer"` and the lifetime of `600` seconds are the example values we started from.

**Please leave alone.** Keep all four claims, and don't swap them for `subject_prefix`, since GitHub's `sub` shows up in several formats. `event_name` matters because outsiders are able to trigger certain other events on main.

**To do in GitHub.** Your workflow must request the audience `https://api.anthropic.com`. Protect main as well, because the rule accepts every job that a push to that branch starts.

**Afterwards.** Unless your rule uses the Default Workspace, which already contains the service account, token exchange also needs this:

```python
client.beta.organization.service_accounts.workspaces.add(
    sa.id, workspace_id="wrkspc_...", workspace_role="workspace_developer"
)
```